Blanking an API key in the hope that the Anthropic CLI (`ant`) will switch to a profile from `ant auth login` does not work. The CLI takes the first match in its credential order, and a variable that is set to an empty string still matches, so the Claude API call goes out with an empty key. That is the behavior of `ANTHROPIC_API_KEY=""`. Removing the variable altogether is what hands control to the profile, and `env -u ANTHROPIC_API_KEY` in front of the command does so for a single call.